Exactly two API calls per question are hard-coded into a moving company's quote builder: one to ask, one to return the driving distance. Some customers get no quote, because the second response asks about truck availability.

In the Claude API, tool results let Claude continue its response, and that continuation can contain new tool calls. A fixed number of rounds therefore does not fit. Manual tool handling needs a loop that checks `stop_reason` on every response.

While the value is `tool_use`, the quote builder runs each tool named in a `tool_use` block, adds the response's `content` unchanged as an `assistant` message, adds a `user` message with the matching `tool_result` blocks, and sends again with the same `tools`. Other `stop_reason` values need their own handling. Because Claude might call a tool again after an error result, the loop should also limit retries.